List RBAC Group Members is an endpoint of the Claude API that returns the members of one RBAC Group. It is called with the GET method, and the ID of the group goes into the path:

```
GET /v1/organizations/rbac_groups/{rbac_group_id}/members
```

The endpoint belongs to the RBAC Groups API and carries that API's availability limit: only Claude Enterprise organizations can use it. Results arrive in pages, with the members in an array named `data`.